**Claude Desktop and Claude Code managed settings**

Claude Desktop runs Chat, Cowork, and Code through its own copy of Claude Code. On a device where an administrator has deployed Claude Code's managed settings for Claude for Government (system-level configuration for the Claude Code command-line tool, which is in early access there), that copy reads those settings too. This includes the proxy values in the `env` block, such as `HTTPS_PROXY`, and any `requiredMaximumVersion` the administrator has set.